**Stopping project work from resuming after a usage limit**

Hitting the five-hour or weekly usage limit pauses a thread or the conversation in a Claude Code project, a public beta feature on Pro, Max, Ultra, Team, and Enterprise plans. The default is to wait, then carry on unprompted when the limit resets. You may prefer to resume manually, by messaging the thread or conversation once the reset has passed. For that, open **Project settings > General** ahead of the reset and switch off **Continue threads automatically when usage limits reset**. The change is project-wide.